**Prompt notes in the single-agent-loop-kit audit**

Step 0 (Audit) of the skill in Anthropic's single-agent-loop-kit repository tells Claude to read the prompt of every agent it finds, and the router's prompt counts as one of them. The router is the component in front of the specialist subagents. While reading, Claude writes down whatever the later fold step will need. Folding means turning a subagent into a skill, tools, or both inside the main agent. These observations go in the "Prompt notes" section of the plan, `single-loop/PLAN.md`.